`--plugin-dir`, the Claude Code flag that loads plugins for one session, can point to a folder that holds several plugins. This requires Claude Code v2.1.265 or later.

```bash
claude --plugin-dir ./plugins
```

Claude Code treats the path as a folder of plugins when it has no `.claude-plugin/` directory and no plugin components, such as skills or agents, at its top level.